One row for each document, one column for each data point, and a source citation in every cell: that is the layout Anthropic's Corporate Counsel Plugin uses when it checks a document set against a typed column schema. The table can be delivered as `.xlsx`, `.csv` or markdown, and its results pass on to the material-contract-schedule skill. This M&A module feature is run with the command below.

```
/corporate-legal:tabular-review
```